Priya, a postdoc in an immunology lab, inherited a single-cell notebook from a student who had left. One line that prepares the data for a model looked different from the newer examples she had seen, and she wanted to know whether it was out of date.

The notebook used scvi-tools, and the line was `scvi.data.setup_anndata(adata, ...)`. The scvi-tools troubleshooting guide in Anthropic's bio-research plugin lists this call as a key difference between versions. In 0.x the setup function was reached through `scvi.data`. In the current 1.x API it is called on the model class `scvi.model.SCVI`:

```python
# 0.x API
scvi.data.setup_anndata(adata, ...)

# 1.x API (current)
scvi.model.SCVI.setup_anndata(adata, ...)
```

Priya's line was the 0.x form, so she rewrote it. Because scvi-tools requires raw integer counts, she pointed it at her counts layer: `scvi.model.SCVI.setup_anndata(adata, layer="counts")`.